**Q: I'm new to this. Once the Claude Tag sample gateway knows a token is genuine, how does it decide who the caller is in our own system?**

The `claude-tag-wif-gateway-sample` gateway takes the verified claims from the token and maps them to a principal, meaning an identity in your system, using a config file. Three styles of mapping appear in the sample. The preferred one is an exact match on the token subject. There is also an optional organization-wide mapping that matches by subject prefix. A third, based on `slack_channel_id`, is shown as an alternative. The code lives in `gateway/mapping.py`, which goes from claims to principal to allowed services, and `config.example.yaml` gives an example mapping with deliberately fake IDs.